The Intercom MCP Server, according to its listing in the Claude marketplace, gives AI tools access to customer data stored in Intercom. Three kinds of data are named in that description: conversations, tickets and user data. The server is what sits behind the Intercom connector that the marketplace on claude.com offers with an "Add to Claude" option.